**Worked example: making a user a Workspace admin with `anthropic_workspace_member`**

Anthropic's reference page for the `anthropic_workspace_member` resource, part of the public beta Anthropic Terraform provider, gives this example:

```terraform
resource "anthropic_workspace_member" "example_workspace_member" {
  workspace_id   = anthropic_workspace.example_workspace.id
  user_id        = "user_01WxYzAbCdEfGhJkMnPqRsTu"
  workspace_role = "workspace_admin"
}
```

Each line supplies its value in a particular way. The `workspace_id` line holds no literal ID. It references the `id` of an `anthropic_workspace` resource named `example_workspace`. The `user_id` line is a literal string, a placeholder that begins with `user_` and stands in for the ID of a real User. The last line assigns the role "workspace_admin".

Suppose the person should be a developer instead of an admin. The block would then read:

```terraform
resource "anthropic_workspace_member" "example_workspace_member" {
  workspace_id   = anthropic_workspace.example_workspace.id
  user_id        = "user_01WxYzAbCdEfGhJkMnPqRsTu"
  workspace_role = "workspace_developer"
}
```

The two remaining choices for `workspace_role` are "workspace_restricted_developer" and "workspace_user", which brings the available values to four. The role `workspace_billing` is not allowed for this argument.

Now suppose the block names the wrong person, and `user_id` is edited to hold another User's ID. That argument cannot be updated in place, so the edit replaces the resource: the existing one is destroyed and a new one is created. The same rule governs `workspace_id`. Pointing it at a different Workspace also destroys and re-creates the resource instead of modifying it.